A marketing analyst asks the help desk why his AI assistant returns an error for the payroll tool, while a colleague in finance uses it without trouble. Both signed in with their work accounts that morning.

The company runs the Enterprise-Managed Authorization extension for the Model Context Protocol (MCP), and the payroll tool is an MCP server. Under this extension, the identity provider (IdP), which handles corporate logins, evaluates access policies before it issues tokens. Those policies cover group membership, role assignments and conditional access rules. An employee who lacks authorization receives an appropriate error, and the MCP client never receives a token for a server that employee isn't authorized to use.

The technician therefore checks the payroll server's policy in the IdP. If the analyst should have access, an administrator makes the change in the company's identity management tools.